An engineer at a logistics firm maintains a Go agent that uses Claude and tools to reconcile shipment records. Now and then a turn ends early, and he has written his own wrapper to notice this and send a follow-up request. He would like to delete the wrapper.

Version 2.27.0 of the Anthropic Go SDK, released on 2026-12-22, added two client helpers for the job: `betaresumption.WithResumes` and `ResumeIf`. They continue a turn that stops early. The same release made the SDK's threads and tool runners resume stopped turns.

That version also brought API support for resumption, a beta that continues a response that stopped at a limit when the request sends `resumption-2026-10-08` and enables `resumption`. He needs 2.27.0 or later of the Go SDK to use the helpers.